# Worked example: from annual profit to a Q2 2025 payment

The arithmetic below comes from the quarterly estimate example in tax-season-organizer, a skill in Anthropic's Small Business plugin. Its subject is a fictional sole proprietor whose annualized net profit is USD 142,000 and who has paid USD 2,000 in estimated tax for Q1 2025. The resulting summary is labeled "Not tax advice".

**Self-employment (SE) tax.** Annualized net profit is multiplied by 92.35% to find the SE base, and the base is multiplied by 15.3%. The whole 15.3% rate applies in this case because the Social Security cap, which the 2025 scenario puts at USD 176,100, is not reached.

```
SE base:   USD 142,000 × 92.35%  = USD 131,137
SE tax:    USD 131,137 × 15.3%   = USD 20,064
```

**Federal income tax.** Half of the SE tax, USD 10,032, is deductible. Taking it off annualized net profit yields adjusted net income, to which an assumed federal bracket is applied. The 22% used here is an estimate that the example says may vary with household income.

```
Adjusted net: USD 142,000 − USD 10,032 = USD 131,968
Federal tax:  USD 131,968 × 22%     = USD 29,033
```

**Annual liability.** The two taxes are summed:

```
SE tax + federal = USD 20,064 + USD 29,033 = USD 49,097
```

**The quarterly payment.** Payments made so far come off the annual total, leaving USD 47,097. That balance is split across the remaining quarters. An estimate for Q2 has 3 of them, so each share is USD 15,699. The example rounds this to about USD 15,700 and gives June 16, 2025 as the date the Q2 2025 payment is due.